Oluwaseun, a high school teacher moving into corporate training, has a phone screen on Thursday and hopes more rounds will follow. Generic lists of interview questions say nothing about this job or about his years in a classroom.

Recruiter BFF, a free job search plugin in the Claude marketplace, includes a skill named interview-guide-engine for this moment. According to the listing, it builds a role-specific interview guide from two inputs: a job posting and the user's own background. It then keeps the guide current round by round. The skill is used when the user mentions an upcoming interview or screen, so Oluwaseun could bring up Thursday's call and share the posting, then return to the guide as later rounds come up.